# How to set up a Kotlin project for an MCP server

These steps prepare a Gradle project for the weather server from the Model Context Protocol (MCP) quickstart, written with the MCP Kotlin SDK. The quickstart assumes that you already know Kotlin and LLMs like Claude.

**1. Check the toolchain.** You need JDK 17 or higher, with both `java` and `gradle` installed. Run `java --version` to confirm the Java installation.

**2. Create the project.** On macOS or Linux:

```bash
mkdir weather
cd weather
gradle init
```

On Windows, the first command is `md weather`, and the other two stay the same. When `gradle init` asks, pick **Application** for the project type and **Kotlin** for the programming language. The IntelliJ IDEA project wizard is another way to create the Kotlin application.

**3. Replace the contents of `build.gradle.kts`.**

```kotlin
val mcpVersion = "0.16.0"
val ktorVersion = "3.2.3"
val slf4jVersion = "2.0.17"

plugins {
    kotlin("jvm") version "2.3.20"
    kotlin("plugin.serialization") version "2.3.20"
    id("com.gradleup.shadow") version "8.3.9"
    application
}

repositories {
    mavenCentral()
}

application {
    mainClass.set("MainKt")
}

dependencies {
    implementation("io.modelcontextprotocol:kotlin-sdk:$mcpVersion")
    implementation("io.ktor:ktor-client-content-negotiation:$ktorVersion")
    implementation("io.ktor:ktor-serialization-kotlinx-json:$ktorVersion")
    implementation("io.ktor:ktor-client-cio:$ktorVersion")
    implementation("org.slf4j:slf4j-simple:$slf4jVersion")
}
```

The first dependency is the MCP Kotlin SDK itself, resolved from Maven Central and pinned to 0.16.0. Its latest versions are listed at https://github.com/modelcontextprotocol/kotlin-sdk/releases. Three Ktor 3.2.3 artifacts follow, and `slf4j-simple` 2.0.17 completes the list. Four plugins are applied, of which only `application` carries no version, and the main class is `MainKt`.

**4. Verify.** Run `./gradlew build` to check that everything is set up correctly before you write server code.